A developer maintains a bot that refactors code across repositories and opens pull requests. The project's configuration pins Claude Sonnet 4.5, with a comment calling it the best choice for coding agents, and he wants to know where the claim came from and how much weight it deserves.

The comment echoes the launch description. Claude Sonnet 4.5 launched on September 29, 2025, and Anthropic then described it as its best model for complex agents and coding, with the highest intelligence across most tasks. A multi-step refactoring bot is both an agent and a coding workload, so the pick made sense. The ranking belongs to that date, however. Anthropic later launched Claude Opus 4.5 on November 24, 2025, Claude Opus 4.6 on February 5, 2026, and Claude Sonnet 4.6 on February 17, 2026.